# Case study: repairing a test suite that inspects raw responses

After a team installed the `anthropic` Python SDK 1.x, its application ran, but one test module needed attention. The module used `.with_raw_response`, the accessor that returns an HTTP-level response object, and it looked like this under 0.x:

```python
from anthropic._legacy_response import LegacyAPIResponse

def fetch_raw(client) -> LegacyAPIResponse:
    return client.messages.with_raw_response.create(...)

async def test_body(sync_client, banner):
    r = fetch_raw(sync_client)
    assert r.text
    assert r.content
    assert r.parse()
    assert banner.text == "ready"
```

The team made four decisions.

The import had to change first. In 1.x the accessor returns `anthropic.APIResponse` on sync clients and `anthropic.AsyncAPIResponse` on async ones, the pair that `.with_streaming_response` already used. The suite's streaming-response tests were therefore left as they were.

Next came the choice of class. The test is an `async def`, but that alone settles nothing. The fixture supplies a synchronous client rather than `AsyncAnthropic` or another `Async*` platform client, and the `.with_raw_response` call carries no `await`. So the annotation became `APIResponse`, and no body read was awaited.

The two sync renames followed. What 0.x offered as `.text` and `.content` are methods in 1.x, spelled `r.text()` and `r.read()`. The sync `r.parse()` call was already correct.

Finally, `banner.text` stayed untouched. The variable `r` traces back through the return value of `fetch_raw` to a `.with_raw_response.` call, whereas `banner` is an unrelated object that happens to have a member of the same name.

```python
from anthropic import APIResponse

def fetch_raw(client) -> APIResponse:
    return client.messages.with_raw_response.create(...)

async def test_body(sync_client, banner):
    r = fetch_raw(sync_client)
    assert r.text()
    assert r.read()
    assert r.parse()
    assert banner.text == "ready"
```